A shopping cart on an MCP (Model Context Protocol) server has to survive across several tool calls. Without a session to hold it, the server can offer one tool that creates the basket and hands back its identifier, and other tools that accept the identifier:

```
create_basket()            // returns basket_id
add_item(basket_id, ...)   // basket_id comes from the call above
```

The `basket_id` here is an explicit state handle, the tool-design pattern described in SEP-2567, which was created on 2026-03-11.